"See how many output tokens went to thinking" is the title of an entry in Anthropic's changelog on claude.com. The entry is listed for the API account type. It announced a change to the Messages API: responses now break thinking tokens out of the output tokens that a developer is billed for, so the portion of billed output spent on thinking can be read as its own figure.